A wedding-venue inquiry responder keeps only IDs in its long-term customer table, and the tokens for one venue are gone from its cache. The venue now wants Claude billing stopped. No token is needed. Claude Platform OAuth (a Beta Service that might not be suitable for production use) has a revocation endpoint that takes IDs as well as tokens. `POST` the client authentication parameters with exactly one of `connection_id`, `user_profile_id`, or `token`:

```bash
curl -X POST https://auth.claude.com/v1/oauth/revoke \
  -H "Content-Type: application/x-www-form-urlencoded" \
  --data-urlencode "client_id=$CLIENT_ID" \
  --data-urlencode "client_assertion_type=urn:ietf:params:oauth:client-assertion-type:jwt-bearer" \
  --data-urlencode "client_assertion=$ASSERTION" \
  --data-urlencode "connection_id=ocon_01HV9Z"
```

A connection is the customer-approved link to the app, and the client assertion is a JWT that the app's identity provider signs. If an OAuth library adds `token_type_hint`, the request is still accepted, but `auth.claude.com` ignores that parameter.